Before shipping, the tester on a farmers' market preorder site copies the address from the login redirect and goes through its parameters one by one. She needs a checklist of what should be present and what should not.

The site uses Sign in with Claude, in beta on Claude Platform, so parameters can change. The redirect goes to `https://auth.claude.com/oauth/authorize`, and its query string holds eight parameters:

- `response_type=code`
- `client_id`, the registered app's ID
- `redirect_uri`, where the browser returns
- `scope`, for example `openid email`
- `state`, a new random value checked on the callback
- `nonce`, a new random value checked when validating the ID token
- `code_challenge`, the `S256` hash of the Proof Key for Code Exchange (PKCE) code verifier
- `code_challenge_method=S256`

The code verifier itself must be absent. If she finds it in the URL, that is a bug, because it is sent later, in the code exchange.